A Claude Managed Agents session can pause for a decision on an agent tool call or on an MCP tool call, so a Java loop that handles just one kind leaves the other unanswered. The same tool confirmation event serves both. With the Anthropic Java SDK, check for an `ASK` permission on `asAgentToolUse()`, where `name()` is also available, and again on `asAgentMcpToolUse()`. This MCP branch denies a paused call.

```java
if (event.isAgentMcpToolUse()) {
    var call = event.asAgentMcpToolUse();
    if (call.evaluatedPermission().equals(Optional.of(BetaManagedAgentsAgentEvaluatedPermission.ASK))) {
        client.beta().sessions().events().send(session.id(), EventSendParams.builder()
            .addEvent(BetaManagedAgentsUserToolConfirmationEventParams.builder()
                .toolUseId(call.id())
                .result(BetaManagedAgentsUserToolConfirmationEventParams.Result.DENY)
                .build())
            .build());
    }
}
```